`io.modelcontextprotocol/clientInfo` is the request metadata key that carries client identity in the Model Context Protocol (MCP). SEP-2575 ("Make MCP Stateless", created 2025-06-18) placed client identity in the per-request `_meta` field. After that SEP reached Final status, pull request #3002 made the key optional. Clients **SHOULD** still include it on every request, unless they are specifically configured not to do so. The current MCP specification gives the authoritative wording.